Paying for Claude Models on Google Cloud (Anthropic managed), the Anthropic-run Claude API reached through a Google Cloud project, involves two separate needs: managing the subscription and billing yourself, and getting help when a billing issue comes up. Both are met on the Google Cloud side. Help with billing issues comes from Google Cloud Support. For managing the subscription and billing directly, go to Google Cloud Marketplace at https://console.cloud.google.com/marketplace.